A freelance developer has been hired by a language school to build a booking tool that sets up video lessons, changes them when students reschedule, and removes them when a lesson is cancelled. She wants working request examples for every stage of a meeting's life in one place.

The Zoom plugin has them. It is a partner-built Claude plugin in the GitHub repository anthropics/knowledge-work-plugins, made for planning, building and debugging Zoom integrations. Its rest-api skill holds a "Meeting Lifecycle" example file at `partner-built/zoom-plugin/skills/rest-api/examples/meeting-lifecycle.md`. The file gives working examples in curl and Node.js for the sequence Create → Update → Start → End → Delete, together with webhook event integration. She can run a curl command to try a call, then read the Node.js function for the same step when writing her application code.